Ravi, a junior Node.js developer at an events agency, must write a listener for Zoom meeting activity. He wants to know which packages to use and where recovery from a dropped connection belongs.

The example in the `setup-zoom-websockets` skill of the partner-built Zoom plugin for Claude uses `ws` for the socket and `axios` for the token request. It handles four socket events: `open`, `message`, `close` and `error`. Each message is parsed with `JSON.parse`, then a switch on `event.event` picks the handling. A comment marks the `close` handler as the place to implement reconnection logic. In shortened form:

```javascript
ws.on('open', () => {
  console.log('WebSocket connection established');
});

ws.on('message', (data) => {
  const event = JSON.parse(data);
  switch (event.event) {
    case 'meeting.started':
      console.log(`Meeting started: ${event.payload.object.topic}`);
      break;
  }
});

ws.on('close', (code, reason) => {
  // Implement reconnection logic
});

ws.on('error', (error) => {
  console.error('WebSocket error:', error);
});
```